# How Claude Tag proves its identity to connected systems

Federated agent access is the Claude Tag feature that lets Claude call an organization's systems without a stored credential. Claude presents a signed identity token instead. The token is a JSON Web Token (JWT), and its contents name both the organization and the agent making the request.

## Two ways the token is consumed

What happens to the token depends on the kind of system that was connected. A gateway run by the organization finds the token in the `Authorization: Bearer` header of the request and verifies it directly. AWS, Google Cloud, and an organization's own authorization server follow a different path: they receive the token in a token exchange and hand back one of their own credentials.

## What a valid signature proves

Every token carries the issuer (`iss`) `https://identity.anthropic.com/agents`. A verifier compares this string exactly, and the `/agents` path is part of it.

That single issuer serves all Claude Tag organizations. A correct issuer and a valid signature therefore establish only that Anthropic issued the token, and a token minted for an unrelated organization passes both tests. The link to a particular organization comes from the subject (`sub`) or from the `tenant` claim, so a verifier must always check one of them.

## Relationship to the draft standard

The token's design is based on an IETF draft, the Workload Authorization Grant specification (draft-carleton-workload-authz-grant). The draft and Claude Tag's tokens can differ. An engineer who finds such a difference should configure the verifier with the values in Claude Tag's identity token reference, not with those in the draft.